Reconnection between the Claude desktop app and a paired desk pet is automatic whenever both sides are awake. Pairing starts with turning on developer mode (Help → Troubleshooting → Enable Developer Mode). The user next opens Developer → Open Hardware Buddy…, clicks Connect and selects the device in the list. A macOS user has to grant the Bluetooth permission that the system asks for on first connect. This is the pairing procedure for claude-desktop-buddy devices.